During a two-month trial, an animation studio required staff to use registered devices with claude.ai, then dropped the rule. The pipeline developer assumes that all projects are now reachable from his tagging script, yet a few private ones from the trial still return `404`.

The setting is **Require trusted devices**, under **Remote sessions** on the Capabilities page of **Organization settings** (claude.ai/admin-settings/capabilities). While it is on, a private project that someone creates on a trusted device can start out protected, meaning that people can use it only on a device they registered as trusted. This protection applies to projects in the new projects experience, and it stays after the organization turns the setting off.

The project tag endpoints (beta, header `ce-project-tags-2026-10-09`) answer `404` for such projects because an Admin API key isn't tied to a device.